A new contributor, Tomasz, has cloned an open-source project containing a Python MCP server and wants to try its tools in a browser before changing any code. He isn't sure what to type first.

The tool he wants is the MCP Inspector, the browser-based debugger included in the Python MCP SDK. Starting it takes two steps in order. First, he activates the project's Python environment; the exact command for that is in the project's README, so he checks there. Second, he runs `mcp dev` with the name of the server file:

```bash
mcp dev mcp_server.py
```

Here `mcp_server.py` is the file that holds the server. The command currently launches version 2 of the inspector, so his machine also needs Node.js 22.19 or later.